Standard approval of an NDA demands a clean pass, and one miss rules it out. The agreement needs a reasonably scoped definition of confidential information, every standard carveout (exclusion), a 1-3 year term with 2-5 year survival, and reasonable governing law. It must be mutual or unilateral in the right direction, allow disclosure to employees, contractors and advisors, and let copies be retained for legal or compliance reasons. It may contain no non-solicitation, non-compete, exclusivity or liquidated damages, and at most a narrow residuals clause. Anthropic's triage-nda skill, in its legal plugin, calls this result GREEN.